**Q: I've built plenty of lead pipelines. What does the Leadfeeder connector expose to Claude for enrichment, meaning adding company and contact data?**

Five of the tools in the Leadfeeder connector for Claude deal with enrichment. Company enrichment has a pair: `create_company_enrichment_job` and `estimate_company_enrichment_job`. Finding contact data has a matching pair: `create_find_contact_data_job` and `estimate_find_contact_data_job`. Each of those two job types thus comes with both a create tool and an estimate tool. The fifth is `enrich_ip`. Leadfeeder's listing in the Claude marketplace names enriching right-fit companies with the right contacts as something you can ask for in plain language, and Leadfeeder says its business contact data comes from its own B2B database.